`POST /v1/user_profiles`, the Claude API endpoint for creating an end customer's user profile, isn't idempotent. Each call produces a new user profile, even when `reference_id`, your own ID for the customer, matches one that already exists. Create one profile per end customer before the first request that carries its ID. Onboarding is a common place for this step. Then store the returned `uprof_` ID and reuse it.